**Q: Am I reading it correctly that the sample frontmatter validator is strict about `model` but barely looks at `allowed-tools`?**

Yes, that's how the example `validate-frontmatter.sh` script works in the testing guide of the command-development skill (plugin-dev plugin, Anthropic's claude-plugins-official repository). When a Claude Code slash command sets `model` in its frontmatter, the script accepts only `sonnet`, `opus` or `haiku` and exits with an error for anything else:

```bash
if ! echo "sonnet opus haiku" | grep -qw "$MODEL"; then
  echo "ERROR: Invalid model '$MODEL' (must be sonnet, opus, or haiku)"
  exit 1
fi
```

For `allowed-tools`, it only confirms the field is there and prints "✓ allowed-tools field present". A comment in the script notes: "Could add more sophisticated validation here".